If neither a Slack channel nor any Claude Tag settings level above it chooses a model, Claude falls back to the product's default model. A choice can be written in two ways, as the name of a model line or as a specific model identifier, and the closest level that makes one takes effect. The setting that carries this choice is `model`, readable through the `anthropic_beta_claude_tag_slack_channels` data source of the Anthropic Terraform provider.